A runbook for a concert-venue seating assistant claims: "Turning off the key we gave Anthropic locks everything in our bucket." The developer reviewing it wants to confirm that line before sign-off. The Claude Platform workspace stores data in the venue's own bucket and has the venue's key attached.

The line overstates things. When a workspace uses both customer-owned storage and a customer-managed key, there are two keys: the bucket's key, created with the bucket, and the customer-managed key, attached to the workspace. Transcripts and Safety Cases in the bucket are encrypted by the bucket's key alone. The customer-managed key doesn't encrypt them.

Sealed Safety Data is the type that is encrypted under both keys. The runbook should therefore list the data types separately and name the bucket's key as the one covering Transcripts and Safety Cases.